`ANTHROPIC_WORKSPACE_ID` is not always honored in Workload Identity Federation on Claude Platform, and profiles (named configuration files) decide when it counts. With a profile loaded, the variable fills `workspace_id` only if the profile omits that field, because environment variables never override what a profile sets explicitly. With the `ant` CLI and no profile, the variable is not passed into the token exchange. `ant` users put `workspace_id` in a federation profile and select the profile by name:

```bash
export ANTHROPIC_PROFILE="staging-profile"
```